**OSC 52 copying in Claude Code over SSH**

OSC 52 is the terminal escape sequence Claude Code uses to send copied text when it runs on a remote machine over SSH, where it can't run a clipboard tool on your local machine. Outside tmux, Claude Code sends the sequence when you run `/copy` or select text in fullscreen rendering. Whether the text reaches the clipboard is up to your terminal. The `/copy` message and the `sent N chars via OSC 52` notice are not confirmation that it arrived.